A bootstrap endpoint is where the Claude Office add-in, when using Anthropic's Entra app, gets per-user settings that are not among the eight pre-registered extension attributes. These include `azure_api_key`, `disabled_features`, `available_models`, `inference_headers`, `gateway_api_format` and the `otlp_*` telemetry keys, all of which go in the endpoint's response. The address of the endpoint, `bootstrap_url`, goes in the manifest as a single value shared by everyone. The endpoint distinguishes one user from another by the Entra token it validates.